Remember a count, carry on, substitute, resume. An application that wants a summary without interrupting a Claude API conversation first notes how many messages it included in the compaction request. It then keeps adding turns to the unshortened history. A response reporting `stop_reason` `"compaction"` lets it drop that many messages from the start and put the returned message in their position. The very next request it makes carries this shortened history. This four-part sequence is background compaction, which Claude Platform provides in beta with the header `compact-2026-09-04` on select models.